**Q: I installed Claude Code with Homebrew and keep forgetting to upgrade it. Can it run the upgrade for me?**

Set the `CLAUDE_CODE_PACKAGE_MANAGER_AUTO_UPDATE` environment variable. It came with Claude Code 2.1.129 on May 6, 2026. When the variable is set on a Homebrew or WinGet installation, Claude Code runs the upgrade command in the background and then prompts you to restart. Homebrew and WinGet are the two package managers it was added for, so a Windows machine with a WinGet install can use it the same way. If `claude --version` shows something older than 2.1.129, upgrade once by hand first so that the variable is recognized.